**Q: I like the idea of Claude Projects, but I'm nervous about it kicking off a pile of parallel work before I trust how it handles my repo. Can I slow it down early on?**

You can, and it's the recommended way to begin. Ask Claude for two limits: propose threads before starting them, and run only a few at a time. A thread is what Claude starts for each task in the project. A message like this covers both:

"Propose threads before starting them, and run a few at a time."

These limits are meant to be temporary. Drop them once a few threads come back the way you want. Claude Projects are in public beta on Pro, Max, Ultra, Team, and Enterprise plans.